**Questions and answers: raw frames in the Zoom Video SDK for Windows**

The answers come from the raw video capture guide in the partner-built Zoom plugin of anthropics/knowledge-work-plugins. Raw frames reach the callback `onRawDataFrameReceived()` as `YUVRawDataI420` objects.

*How do I find a frame's dimensions?* Call `GetStreamWidth()` and `GetStreamHeight()`, which both return `unsigned int`. The class also offers `GetRotation()`, an `unsigned int` equal to 0, 90, 180 or 270, and `GetTimeStamp()`, an `unsigned long long`.

*Why do the dimensions matter after capture?* FFmpeg's `-video_size WxH` flag states the frame dimensions of a raw YUV file, and the value must match the captured frames.

*Which other FFmpeg flags does raw input use?* `-f rawvideo` marks the input as raw video without a container, `-pixel_format yuv420p` names the I420/YUV420 planar format, and `-framerate 30` sets an assumed frame rate.

*Can another thread work on a frame after the callback returns?* Yes, provided a reference is added first. Inside the callback, check `data->CanAddRef()`, call `data->AddRef()` so that the frame survives, and queue it. The processing thread must call `frame->Release()` once it has finished with that frame.

*Do AI processing and display need the same resolution?* No. The guide suggests a lower resolution for AI work and a higher one for display. The raw pipe is subscribed with `pipe->subscribe(ZoomVideoSDKResolution_360P, aiDelegate)`, while the Canvas API, which handles video rendering, is subscribed with `user->GetVideoCanvas()->subscribeWithView(hwnd, aspect, ZoomVideoSDKResolution_720P)`.